Beatriz leads a backend team whose database migration checklist sits in her own home directory. The team runs Claude Code cloud sessions on the repository, and she would rather not have each engineer enable the checklist on a claude.ai account.

The checklist is a skill, a folder holding a `SKILL.md` file. For cloud sessions, committing the skill to the repository's `.claude/skills/` is the alternative to enabling it on a claude.ai account:

```text
from:  ~/.claude/skills/migrate/SKILL.md
to:    .claude/skills/migrate/SKILL.md   (committed)
```

Two cautions apply. If the team uses a project with cloud threads, Beatriz needs to check which of those threads load the repository's skill. Packaging the checklist in a plugin that is enabled only in her user settings wouldn't solve the problem, because such plugins don't load in cloud sessions.